**The Claude Platform and Claude Enterprise lists of features CMEK turns off**

The Claude Platform list and the Claude Enterprise list are two separate lists of features that customer-managed encryption keys (CMEK) turn off. Consult the one for your product when a feature stops working, since it might be among them. A CMEK problem that fits none of the documented causes goes to your Anthropic account team.